**How do I add a note to a memory store through the Claude API?**

*I've got a memory store already. Which endpoint puts a new memory in it?*

Use Create a Memory, one of the Claude API's beta memory store endpoints. Send a POST to `/v1/memory_stores/{memory_store_id}/memories`. The `memory_store_id` in the URL is the ID of the store that should hold the new memory, and it begins with `memstore_`.

```bash
curl https://api.anthropic.com/v1/memory_stores/$MEMORY_STORE_ID/memories \
    -H 'Content-Type: application/json' \
    -H 'anthropic-version: 2026-10-21' \
    -H 'anthropic-beta: agent-memory-2026-07-22' \
    -H "Authorization: Bearer $ANTHROPIC_API_KEY" \
    -d '{"content": "Deploys happen on Tuesdays.", "path": "/projects/foo/notes.md"}'
```

The store is named only in the URL. The JSON body carries the new memory's `path` and `content`, and a 200 response returns the memory object that was created.